**Q: We're unsure whether privilege covers this investigation. Can we start the files in the employment-legal plugin now and sort out the labels later?**

The plugin's internal-investigation skill, published in Anthropic's claude-for-legal repository, advises the opposite order. If there is any doubt about whether privilege applies, the attorney should resolve it before investigation files are created. The stated reason is that improperly labeled materials can create problems in discovery if privilege is later challenged.

Timing matters here because every file, log, memo and summary that the skill produces opens with a work-product header. That header reflects intended protection without establishing privilege, and the skill notes that its default labeling may be misleading when an investigation is not attorney-directed.